A data-cleaning agent for a survey company runs on Claude Sonnet 5.5. After every single tool result, the app appends the same one-turn hint about batching lookups, and the developer notices the hint often has no visible effect.

The hint is a turn-scoped system message: a Messages API `role: "system"` message with `clear_at: "next_user_message"`, which reaches the model only until a later user message exists. The feature is in beta and uses the `mid-conversation-system-clear-at-2026-08-21` header.

Frequency is a likely cause here. Claude Sonnet 5.5 might ignore a reminder that follows every tool result, so on that model the app should send reminders less often, skipping some rounds. Copies already sent remain in `messages` unchanged, where they cost no input tokens once cleared.